After weeks of experiments, the delegation settings on a board game rules assistant are a tangle, and its developer wants a clean slate without rebuilding the agent. Claude Managed Agents (beta, header `managed-agents-2026-04-01`) offers one in any update that keeps the `multiagent_20261001` type, which Amazon Bedrock doesn't support. A setting or field sent as `null` takes its default, along with everything inside it, whatever was stored:

```json
{"multiagent": {"type": "multiagent_20261001", "subagents": null}}
```

Here `subagents`, the setting for delegation, returns to its default of enabled, and its contents, such as `predefined_agents`, are reset too.

Changing a setting's `type` has a related effect. Sending `subagents` as `{"type": "disabled"}` when it was stored as enabled replaces the stored setting, and any fields left out take their defaults instead of keeping earlier values. Only omitting a setting, or omitting a field while its setting's `type` is unchanged, preserves what was stored.